When earlier turns of a Claude API conversation hold thinking blocks, a developer may want control over both context use and prompt caching. Adding these arguments to `client.beta.messages.create` in the Python SDK provides it:

```python
betas=["context-management-2025-06-27"],
context_management={
    "edits": [
        {
            "type": "clear_thinking_20251015",
            "keep": {"type": "thinking_turns", "value": 2},
        }
    ]
},
```

With a value of 2, the two latest assistant turns retain their thinking. This strategy is called thinking block clearing and is part of the context editing beta.